Where most of a person's real work happens is the test for choosing between two installable surfaces, Claude in Chrome and Claude in M365. Someone whose work is mostly done in Chrome would pick the first, and someone who works mainly in M365 would pick the second. The exercise, from the Claude Academy course "Introduction to Claude Cowork", is to install the chosen surface and try it on a single task.